An MCP client is the component that an AI assistant or agent builds in order to implement the Model Context Protocol (MCP). According to Anthropic, once the client is in place the assistant can connect to thousands of MCP-compatible applications and community-built MCP servers. These range from specialized coding tools to enterprise workflow platforms, and no custom integration has to be built for each one.